Tomás builds a Model Context Protocol (MCP) server whose calendar-editing tool needs more permissions than its read-only tools. He wants a client that calls the editing tool to be told which extra permissions it lacks, and he is weighing whether sending authentication hints in responses is worth the effort.

MCP proposal SEP-985 (created 2025-07-16) anticipated this case. RFC 9728 says a protected resource MAY return the `WWW-Authenticate` header, but SEP-985 deliberately deviated a bit and said MCP servers SHOULD return it. The stated reason was that the header makes features such as incremental authorization easier: a client requests a tool, needs additional scopes (OAuth permissions), and receives a `WWW-Authenticate` challenge indicating those scopes.

For Tomás, that favors emitting the header from his server. SEP-985 is Final and preserved as a historical record, so he takes the binding details from the current MCP specification.